About $13 for each day a developer is active, and roughly $150-250 for each developer over a month: those are the average figures for Claude Code in enterprise deployments. Nine in ten users (90%) stay under $30 per active day. A manager drafting a first budget can treat these as reference points, keeping in mind that Claude Code charges by API token consumption and that per-developer spend varies widely.